Claude works in a retailer's Slack workspace, and the workspace administrator is asked how the spending divides between direct messages and scheduled work. She had planned to guess from message counts.

Claude Tag is Claude in Slack, and the Claude API's beta Get Cost By Dimension endpoint reports its cost by spend category. The `claude_tag_categories[]` filter accepts `dm`, `engaged`, `monitoring`, `proactive` and `scheduled`, while `group_by[]=claude_tag_category` breaks out per-category values.

```
GET /v1/organizations/analytics/cost?starting_at=2026-06-01T00:00:00Z&claude_tag_categories[]=dm&claude_tag_categories[]=scheduled&group_by[]=claude_tag_category
```

Usage with no category never matches the filter, so even listing all five values leaves uncategorized usage out. She calls the endpoint with an API key that has the `read:analytics` scope or with an Admin API key.